At a portfolio company 12 months from exit, an AI project either has to appear in last-twelve-months (LTM) EBITDA for the confidential information memorandum (CIM) or be skipped. With 3 years left before exit the situation differs, because that company can afford a foundational data project. The contrast shows how the remaining hold period sets the urgency of AI work, a rule laid down in Portfolio AI Readiness, the ai-readiness skill of the private-equity plugin in Anthropic's financial-services repository on GitHub.